**`process_tool_calls(response: Message) -> list[ToolResultBlockParam]`**

This example Python function answers one turn of the Claude API's browser use tool. It ignores blocks that aren't browser calls, runs the rest in order through a dispatcher, and marks everything after the first exception as not executed. Every browser call gets an appended result.

```python
NOT_EXECUTED = "Not executed: an earlier action in this turn failed."


def handle_browser_action(name, tool_input):
    if name == "navigate":
        return f"navigated to {tool_input['url']}"
    raise ValueError(f"Unknown or unimplemented member: {name}")


def process_tool_calls(response: Message) -> list[ToolResultBlockParam]:
    tool_results: list[ToolResultBlockParam] = []
    failed = False
    for block in response.content:
        if block.type != "tool_use" or block.toolset_name != "browser":
            continue
        result: ToolResultBlockParam = {
            "type": "tool_result",
            "tool_use_id": block.id,
            "toolset_name": "browser",
        }
        if failed:
            result["content"] = NOT_EXECUTED
            result["is_error"] = True
        else:
            try:
                result["content"] = handle_browser_action(block.name, block.input)
            except Exception as err:
                result["content"] = f"Error: {err}"
                result["is_error"] = True
                failed = True
        tool_results.append(result)
    return tool_results
```